Independent of the Enterprise Frontier Safeguards (EFS, in beta) terms, the data retention exemption lets Covered Models, which otherwise require data retention, run under a vendor's Legacy zero data retention (Legacy ZDR). The company accepts no terms for it. Even when Anthropic's Verification Portal shows **You're approved** with **Set up organizations**, meaning the EFS terms aren't open to the company, the exemption remains available where Legacy ZDR applies. The vendor must have Legacy ZDR and have completed its own steps with Anthropic, and Cyber Verification Program requests aren't covered.